**Q: What exactly does the claude-tag-wif-gateway-sample check on an incoming token, and what does a failing caller get back?**

The sample gateway runs four checks on every Claude Tag identity token, implemented in `gateway/auth.py` and `gateway/jwks.py`. It verifies the signature, requires an exact match against the accepted issuers, confirms the audience you registered, and checks expiry. A token that fails any of them is rejected with a generic 401.

Those four cover most of the list in the Claude Tag documentation, which names five checks. The fifth is the subject check, where the token's subject, which identifies one agent, is mapped to a principal in your system. The sample handles that mapping from a config file, in `gateway/mapping.py`.